Run directories from different evals need not share a layout in order to get a hillclimb report on Claude Platform. Reading the directory is the job of an adapter, and building `report.html` is the job of a separate renderer. Everything the renderer learns about the run passes through one file whose shape is set by the hillclimb v2 state schema. That file is named `state.json`.